**Holding a promise open until Zoom's activation webhook arrives**

A webhook reaches the server in a separate request, so code waiting on a new Zoom user needs somewhere to keep its pending state. The Zoom plugin's example keeps it in a Map called `pendingUsers`, keyed by user ID:

```javascript
pendingUsers.set(user.id, { resolve, reject, timeout, user });
```

Each entry holds the promise's two settle functions, the timer and the created user. The timer runs for 300000 ms, or 5 minutes; if no webhook has come by then, the entry is removed and the promise rejects with `User ${user.id} activation timeout`. This logic is the `createUserAndWait` function in the Zoom plugin of Anthropic's knowledge-work-plugins repository.